Anjali works in a shop where one module is .NET, another is Java, and a third uses a test tool that writes no results file. She wants test outcomes for all three to appear while she modernizes them.

The code-modernization plugin's live progress pane, an early-access feature for Claude Code, works with any test runner. It takes a module's results from the reports the module left: JUnit XML in the usual places, Visual Studio `.trx` files, or `.modernize/test-report.json`. Where a runner leaves no report, the pane uses a test command run in that module's directory during the session, such as Maven, Gradle, pytest, Jest, dotnet, go, cargo, rspec, phpunit and more. For her third module, Anjali needs the tests to be run from its own directory during the session.